`contact_center_team:read:admin` is the Zoom Contact Center classic OAuth scope associated with Get a team, List teams, List team's parent teams, List a team's child teams, List team supervisors and List team agents. Its counterpart, `contact_center_team:write:admin`, is associated with creating, updating, moving and deleting a team, and with assigning and unassigning team supervisors and team agents. The Zoom plugin's oauth skill in anthropics/knowledge-work-plugins lists both.